Zero data retention (ZDR) for Claude Code does not stop Anthropic from storing Security posture attestations, the records in claude.ai of how an organization stands on a security control. Under ZDR for Claude Code, an attestation's fields are stored and its comment is stored. Anthropic likewise stores attestations under customer-managed encryption keys (CMEK) and on a HIPAA-ready Enterprise plan. None of the three settings shortens how long the fields or a saved comment are kept.